Datadog (EU), Datadog (AP1), and Datadog (AP2) are the Claude Tag connector entries for Datadog's non-US sites. Datadog (EU) connects to `api.datadoghq.eu`, Datadog (AP1) to `api.ap1.datadoghq.com`, and Datadog (AP2) to `api.ap2.datadoghq.com`. The entries appear after clicking Add under Organization settings > Claude Tag > Claude's connectors. A Datadog key only works against its own site, so the chosen entry must match the account.